# Worked example: one stock price lookup with a client tool

This example follows a client tool, meaning a tool that your own code runs, through the beta Claude Messages API (`POST /v1/messages`).

**The definition.** Each client tool in the `tools` array has a `name`, a `description`, and an `input_schema`. The description is optional but strongly recommended. The schema is JSON Schema (draft 2020-12) and describes the `input` that the model will produce.

```json
[
  {
    "name": "get_stock_price",
    "description": "Get the current stock price for a given ticker symbol.",
    "input_schema": {
      "type": "object",
      "properties": {
        "ticker": {
          "type": "string",
          "description": "The stock ticker symbol, e.g. AAPL for Apple Inc."
        }
      },
      "required": ["ticker"]
    }
  }
]
```

**The response.** Suppose the user asks, "What's the S&P 500 at today?" The API returns a `BetaMessage` object whose `type` is always `"message"`. Its `id` is a unique identifier whose format and length may change over time. Its `content` is an array of blocks, and each block's `type` determines its shape. A plain reply looks like `[{"type": "text", "text": "Hi, I'm Claude."}]`, but for this question the array might hold a tool call:

```json
[
  {
    "type": "tool_use",
    "id": "toolu_01D7FLrfh4GYq7yT1ULFeyMV",
    "name": "get_stock_price",
    "input": { "ticker": "^GSPC" }
  }
]
```

**The result.** Your code runs `get_stock_price` with `{"ticker": "^GSPC"}`. Returning the outcome is optional. If you do return it, place it in a subsequent `user` message and copy the `id` of the `tool_use` block into `tool_use_id`:

```json
[
  {
    "type": "tool_result",
    "tool_use_id": "toolu_01D7FLrfh4GYq7yT1ULFeyMV",
    "content": "259.75 USD"
  }
]
```